**Q: Dropdowns and checkboxes with Claude's browser use tool: click through them, or set them directly?**

They can be set directly with `form_input`, part of `browser_toolset_20260801` on the Claude API. It takes `target`, a `RefTarget` that identifies a referenced element (a coordinate isn't accepted here), and `value`, which may be a `string`, `number`, or `boolean`. An optional `tab_id` selects the tab.

For a checkbox, `value` is a `boolean`. For a select element, it is either an option's value or the option's visible text, so the handler in your application should be able to match on both. Element references such as `[ref_2]` come from the `read_page` and `find` members.